**Cmd+Shift+T in the Code tab of Claude Desktop**

Cmd+Shift+T, or Ctrl+Shift+T on Windows and Linux, reopens a session window that was just closed. The window comes back with its sessions and its layout. The shortcut is pressed in the Code tab and was added in Claude Desktop v19.39161.4, released on 2026-12-18. In that version, third-party deployments did not receive the addition.